**All I have is a test case id from a colleague. Do I need to spell out every other setting before Claude can start a Kobiton run for it?**

No. The Testing plugin for Kobiton in the Claude marketplace has a skill named `create-test-run` that covers this situation. It creates a test run on Kobiton, the mobile testing platform, starting from either a test case or a test suite, and afterwards it offers to monitor that run.

For incomplete requests, the skill's instructions tell Claude to fill in whatever is missing with sensible defaults. That applies when the user supplies only partial details, and it explicitly includes the case where the only thing given is a test case id.